`subTxId` is the internal ID of a TRES sub-transaction, and the `tres-invoice-bill-matching` skill (TRES Finance plugin for Claude Code) tells Claude never to show it, or internal IDs like it, to the user, because they are meaningless to them. Claude keeps the `subTxId` internally for the mutation that records the match with an invoice or bill. In all user-visible output it refers to the transaction by its hash.